**Using a feature before it joins the standard Claude API**

Experimental features and new model capabilities can be available on Claude Platform ahead of their arrival in the standard API. A developer gains access to them by sending a beta header. Calling a private Model Context Protocol (MCP) server through an MCP tunnel (research preview) from the Messages API shows the mechanism: the request carries an `mcp-client-*` beta header such as `mcp-client-2025-11-20`, which the Python SDK takes as `betas=["mcp-client-2025-11-20"]` in `client.beta.messages.create`.